**Q: Our team rewrites 40-page handbooks through the Claude API using Claude Fable 5.1. The jobs crawl at `xhigh` effort, and `max` is worse. Where is the time going?**

It likely goes into drafting the handbook twice. At `xhigh`, and especially at `max`, Claude Fable 5.1 can think longer before it begins its reply. When one request asks for a long deliverable like a full document rewrite, the model might compose much of it in its thinking and then write it again as the answer. You wait longer and use more output tokens.

The simplest fix is to send these requests at `high`, the recommended starting effort level. Step up to `xhigh` or `max` only for jobs where you have measured a quality gain.